One line from the proxy and four from `cloudflared`: those are the counts to look for after starting the Docker Compose stack in the Claude Platform quickstart for MCP tunnels, which are in research preview. A developer who checks immediately may see no matches, because the containers need a few seconds to start; the remedy is to rerun the check.

```powershell
docker compose logs mcp-proxy | Select-String "route configured"
docker compose logs cloudflared | Select-String "Registered tunnel connection"
```

The single `mcp-proxy` line concerns the `echo` route and contains `route configured`. The four others contain `Registered tunnel connection`.